Claude Enterprise's Skill content scanning decides whether a custom Skill in claude.ai or Claude Cowork can be used, based on the state of its automated security scan:

| Scan state | Effect on the Skill |
| --- | --- |
| Failed | Blocked from use |
| Not yet completed | Blocked from use |
| Passed with a warning | Usable, behind a caution notice |

An unfinished scan therefore has the same effect on availability as a failed one.